The Zoom Meeting SDK's raw-data send interfaces, `IZoomSDKVideoSource` (virtual camera), `IZoomSDKVirtualAudioMicEvent` (virtual microphone) and `IZoomSDKShareSource` (virtual share source), share one pattern on Windows. According to the Zoom plugin's send-raw-data example, the developer first implements the interface, then passes the implementation during meeting join or start. After that, the SDK calls the developer's callbacks when it is ready to send.